**Q: Can Claude make an animated explainer video? And if one number is wrong, do I have to redo the whole thing?**

Claude's Motion template handles this. It is an artifact template, in beta, that turns your content into animated explainers, charts, and walkthroughs, and you export the result as an MP4 video.

A wrong number doesn't mean starting over. Ask Claude to change a single detail, such as a word, a number, or the timing, and everything else stays as it was.

Motion is limited to Team and Enterprise plans, so Free, Pro, Max, and Ultra don't include it. Team plans have it on by default. On Enterprise plans it stays off until an owner turns it on.